**Opening a Claude policy with the time staff get back**

Time returned to staff is the recommended opening theme for a nonprofit's AI use policy for Claude. An example from the fictional Riverbend Community Services reads: "Riverbend uses AI tools to give staff time back for the work only people can do." This statement of why the organization uses AI forms the purpose section. In Claude Academy's tutorial for nonprofits on Team and Enterprise plans, purpose is the first of six decisions that the admin settles together with the policy's signer, with every decision turning into a brief section.